During code review on a pest-control advice bot, someone spots a check that treats `stop_reason == "compaction"` as the only sign that a request paused for summarizing. The bot uses threshold compaction on the Claude Messages API (beta, header `compact-2026-01-12`) with `pause_after_compaction`, so that it can reinsert recent turns after the summary.

The check has a gap: when the summary is blocked, `stop_reason` is `"refusal"`, not `"compaction"`. Search the response for the `compaction` block itself, which is where the summary lives. In Python:

```python
compaction_block = next(
    (block for block in response.content if block.type == "compaction"), None
)

if compaction_block is not None and compaction_block.content is not None:
    ...  # rebuild the history here
```

Both conditions matter. A block whose `content` is `None` holds no summary, so the bot must leave its history intact and continue the request with the full conversation.